A call-center analytics firm has a spreadsheet listing which release of the `Anthropic` NuGet package each of its .NET workers runs: one on 11.x, two on 12.x, and a new one on 13.0.0. The manager wants a column showing which of them send their Claude API requests under API version `2026-10-21`.

Only the worker on 13.0.0 gets a yes. The `Anthropic` package is the official Anthropic C# SDK, and 13.0.0 is its first release to use `2026-10-21`. Each major version of the SDK (the first number in the package version) uses the API version that was current when that major version was released, so the 11.x and 12.x workers use the API version from their own release time. To turn those rows into a yes, the team upgrades those workers to the new major version.